**Preparing a parser for new kinds of enrollment actor**

A parser that expects a user ID and an email address on every Claude Academy enrollment rests on an assumption that may not last, because Anthropic can add actor types to the Admin API and those two fields belong to a single type. That type, used for members, is `user_actor`, found in `actor.type`. On such a record the email is in `actor.email_address`, and the ID that matches the List members results is in `actor.user_id`.